**Q: I've spent years on the credit side, and everyone defines leverage a little differently. How does Anthropic's 3-statement-model skill define debt and its credit ratios?**

The skill's formula reference, in the model-builder plugin of the anthropics/financial-services repository, counts Total Debt as the current portion of debt plus long-term debt, and Net Debt as Total Debt minus cash. Leverage is shown as both Total Debt / EBITDA and Net Debt / EBITDA, with EBITDA taken from the income statement (IS). The other ratios are:

```
Interest Coverage     = EBITDA / Interest Expense (from IS)
Net Int Exp % Debt    = Net Interest Expense / Long-Term Debt
Debt / Total Cap      = Total Debt / (Total Debt + Total Equity)
Debt / Equity         = Total Debt / Total Equity
```

Interest coverage uses EBITDA as its numerator, and Net Interest Expense % Debt divides by Long-Term Debt rather than Total Debt.